**If I run the month-end close in Claude, it fixes my books for me and I can skip the accountant, right?**

That isn't how it works. The `/close-month` skill in the Claude for Small Business plugin produces a close packet for your accountant to work from. The packet has two parts: a reconciliation spreadsheet in which every transaction is either matched or flagged, and a one-page plain-English summary you can forward. Claude's role is preparing the reconciliation. What actually gets changed in the books is a call for you and your accountant to make.